Before promising a dashboard that shows every model run inside a request, the lead of a weather-alert service checks where the product is hosted. It reaches Claude through Microsoft Foundry today, and a second deployment on another platform is under discussion.

Seeing each model run requires OpenTelemetry API tracing, and its platform support is narrower than a team might assume. API tracing, whether alone or combined with SDK tracing, is supported on three platforms:

- Claude API
- Claude Platform on AWS
- Claude Models on Google Cloud (Anthropic managed)

Microsoft Foundry is not among them, so the promised view needs a deployment on one of these three. SDK tracing, the kind set up in code with the Anthropic SDK, has its own separate platform availability, and the team should check that independently for the Foundry deployment.